The `claude-code/mods/` folder in the anthropics/claude-code-playground repository is organized with one folder per mod, a mod being a Claude Code plugin with a hooks module that can change Claude Code's behavior and draw its own UI. Every one of these folders is a complete plugin. Each also carries a README that explains how the mod was built, and that README is based on the repository's template file, `_template/README.md`.